Was the search request at fault, or did something break internally? The web search tool on the Claude Messages API answers through its error code. A bad search query parameter yields `invalid_tool_input`. A query longer than the maximum yields `query_too_long`. A request that has grown too large, usually from a lengthy domain filter list such as `allowed_domains` or `blocked_domains`, yields `request_too_large`. When an internal error occurred, the code is `unavailable`. The HTTP status stays 200 in all four cases, and the search result block carries the code:

```json
{
  "type": "web_search_tool_result",
  "tool_use_id": "srvtoolu_a93jad",
  "content": {
    "type": "web_search_tool_result_error",
    "error_code": "invalid_tool_input"
  }
}
```